**Q: Our senior dev insists a Claude API list result in PHP behaves like an array of records, so plain iteration is all we need. Is he right?**

He isn't. In the Claude API PHP SDK, a list call such as `$client->models->list()` hands back a page object. You can put it in a `foreach`, but each loop variable will be a page, not a model or any other individual record. Code that treats that variable as an item is working with the wrong object.

Ask the page for its items explicitly. `pagingEachItem()` fetches all of them, and `getItems()` returns just those on the current page:

```php
$page = $client->models->list();

foreach ($page->pagingEachItem() as $model) {
    echo $model->id, "\n";
}
```